# Decision guide: three symptoms in a Zoom Video SDK Windows integration

The Zoom plugin in anthropics/knowledge-work-plugins includes a preflight runbook for Video SDK apps on Windows, and its fast decision tree matches three symptoms with likely causes.

| Symptom | Where the runbook points |
|---|---|
| Join fails immediately | Invalid or expired token, or session field mismatch |
| Media state is stuck | Listener binding/order issue, or permission/device problem |
| Behavior is inconsistent after an update | Wrapper/native SDK version mismatch |

**If the join fails immediately,** go back over the credentials that the runbook requires. The token is a session JWT that the backend generates, and the app's SDK Key and Secret stay on the server. The session fields are `sessionName`, `userName` and role type, and all of them should be resolved before the app tries to join. Check whether the token is invalid or expired, and whether any of those fields is mismatched.

**If media state is stuck,** there are two directions to look. One is how event listeners are bound and in what order. The other is a problem with permissions or devices.

**If the app became inconsistent after an update,** compare the wrapper's version with that of the native SDK, since a mismatch between them is the cause the runbook names. A related caution in the same runbook is that SDK and API names can drift from version to version, so the names in use should be validated against the docs or raw docs before release.